Kitchen staff at a restaurant chain use an app with two question boxes. One sits on a recipe card that is already loaded on screen. The other is open-ended, covering supplier notices that are updated all day. The developer wonders how to feed company content to Claude for each.

Both can use `search_result` blocks in the Messages API, which let Claude cite your content by source and title, but they suit different delivery methods. For supplier notices, define a custom tool that returns the blocks in its `tool_result`. This tool-based method fits real-time searches and dynamic RAG (Retrieval-Augmented Generation). For the recipe card, place the block directly in the user message, since the top-level method fits content that has already been fetched.

Set `"citations": {"enabled": true}` on all blocks to get citations. The two methods can share a conversation. Managed Agents accepts search results only in tool results.